**I'm new to AWS permissions. What do I grant so the long-horizon coding agent demo can write its container logs?**

LEARNINGS.md in `anthropics/riv2025-long-horizon-coding-agent-demo` says to add an inline policy to the AgentCore execution role, because the CDK-generated `AgentCoreCloudWatchPolicy` contained no CloudWatch Logs permissions:

```json
{
  "Version": "2012-10-17",
  "Statement": [{
    "Effect": "Allow",
    "Action": [
      "logs:CreateLogGroup",
      "logs:CreateLogStream",
      "logs:PutLogEvents",
      "logs:DescribeLogGroups",
      "logs:DescribeLogStreams"
    ],
    "Resource": "arn:aws:logs:<REGION>:<ACCOUNT_ID>:log-group:/aws/bedrock-agentcore/*:*"
  }]
}
```

Substitute your target AWS region for `<REGION>` and your 12-digit account number for `<ACCOUNT_ID>`. The five actions apply to log groups under `/aws/bedrock-agentcore/`. The inline policy is a manual patch; the root fix that the document lists as still needed is to add `logs:*` to `AgentCoreCloudWatchPolicy` in the CDK stack.